Two volunteers preparing a handout for a design meetup have agreed on a grayscale look and now disagree about lettering. One expects the titles and the paragraphs to need unrelated fonts, and the other wants to know what their chosen style actually prescribes.

Their style is Modern Minimalist, a theme in the theme-factory skill of Anthropic's anthropics/skills repository on GitHub. Its typography has two entries. Headers are set in DejaVu Sans Bold, and body text is set in DejaVu Sans. Both entries name DejaVu Sans, so no second typeface is called for, and the bold version is what marks a header. To follow Modern Minimalist, the volunteers put each title on the handout in DejaVu Sans Bold and each paragraph in DejaVu Sans.